### "Reply with the number only" seemed harmless

*My parser wants a bare figure, so that's what I request from Claude Opus 5.6 at `medium` effort. Could the instruction itself hurt accuracy?*

It can. Asked for only a number at `low` or `medium` effort, Claude Opus 5.6 (`claude-opus-5-6`) occasionally skips steps and miscalculates. Effort is the setting that controls how often and how deeply Claude thinks under adaptive thinking, and these are its two lowest levels: `low` thinks as little as possible, and `medium` can skip thinking on routine questions. To prevent the error, have the model work out the calculation instead of asking for the figure alone. Because the slip is occasional, a handful of correct results doesn't rule it out.